**The remark that nobody followed up**

During a routine call, a client mentioned that her aunt had left her some money. Her advisor meant to call back about it, got busy, and forgot. The client service manager who later hears this story wants such remarks caught before a household drifts away.

Client Signals is the Zocks feature built for this. Zocks is an AI assistant for financial advisors, powered by Claude and listed on the Claude Marketplace. According to Zocks, Client Signals detects inheritances, job changes, and retirements from every conversation and flags them for outreach. The aunt's bequest is an inheritance, one of the life events that the feature detects.

Zocks states the aim as catching life events before clients leave, "so no household goes quiet unnoticed." For the service manager, the flag marks which client needs to be contacted.